Workspace archiving, a required part of deleting an Enterprise Frontier Safeguards (EFS) customer's user profile on Claude Platform, can't be undone. It detaches the linked workspace's bucket and stops requests, though not always at once. The workspace's files and message batch results aren't deleted by it, and afterward the platform can neither download nor delete them. A platform therefore downloads what it needs and deletes what it must erase beforehand.